Nothing to sign appears on screen for the admin of a language-exchange events platform, who came to accept Anthropic's agreement for no-retention service. The company uses Claude Models on Google Cloud (Google managed) and has several Google Cloud projects. An engineer suggests connecting whichever project is busiest to see whether that fixes it.

Guessing is the wrong move. When the Verification Portal doesn't show the **Platform Zero Data Retention terms**, the company asks its Anthropic account team before continuing. On Claude Models on Google Cloud (Google managed), a project might first need to be linked for **Customer use**, and the account team is the one to ask which project that should be.

The admin writes to the account team with that question. The engineer meanwhile reads Anthropic's guidance titled "Keep ZDR off a Google Cloud project", where ZDR stands for zero data retention.